**What is left after caching and trimming are done**

Once a Claude API team has tried settings such as caching and streaming, and then changes to input, the agent loop and output, the remaining options carry a price in dollars, capability or answers. They are using fast mode, changing effort, choosing another model, turning thinking off and putting limits on the longest task. These five are called tradeoff levers, and that price explains why they come last by default.